Turning on live captions in a Zoom Video SDK for Web session involves enabling transcription and telling the system which language the user speaks, provided the Zoom account has live transcription enabled and the session offers the feature. As the Zoom plugin's guide in Anthropic's knowledge-work-plugins repository shows, the language is set with `setSpeakingLanguage()`, and the feature itself is switched on with `startLiveTranscription()`.

```javascript
const transcriptionClient = client.getLiveTranscriptionClient();

try {
  await transcriptionClient.startLiveTranscription();
  console.log('Live transcription started');
} catch (error) {
  console.error('Failed to start transcription:', error);
}
```